The period at the end of `Fixes <SHORT-ID>.` matters in pull requests opened by the Sentry autofix quickstart for Claude Managed Agents. Sentry keeps reading a reference across plain words and line breaks and stops only at punctuation. For the same reason, host-written pull request text contains the verbs fix, close and resolve just once in total, in that line. The quickstart's counterpart to GitHub's keyword rule and to Sentry's parser, `src/sentry/utils/groupreference.py` in getsentry/sentry, is the function `hasClosingReference` in `src/github.ts`.